**When a Claude Code hook cannot be narrowed by a matcher**

If a Claude Code hook keeps firing on each occurrence of its event, check whether that event accepts a matcher at all. Ten events offer no such filter and run their hooks every time. They are `Stop`, `UserPromptSubmit`, `PostToolBatch` and `MessageDisplay`; `TaskCreated`, `TaskCompleted` and `TeammateIdle`; and `WorktreeCreate`, `WorktreeRemove` and `CwdChanged`.